A growth lead is told to "pick a number" for next quarter's signup conversion and does not want to guess. The metrics-review skill in Anthropic's product-management plugin lists five inputs to work through when setting a metric target.

Baseline comes first: it is the current value, and a reliable one is needed before any target is set. Benchmark asks what comparable products achieve, since industry benchmarks provide context. Trajectory is the current trend of the metric. Effort is how much investment stands behind the goal, and bigger bets warrant more ambitious targets. Confidence is how sure the team is of hitting the target.

If the growth lead finds that the current conversion figure is unreliable, that has to be fixed before a number is chosen. The other four inputs then shape how far above the baseline to aim.